A warehouse software developer named Tunde is building a status panel for the bulk jobs his team sends to Claude. He has been keeping start times, finish times and progress in a separate spreadsheet because he isn't sure what the service can tell him.

With the Message Batches API, which handles many Messages requests asynchronously, one call supplies that information. In the Claude Cookbook's tutorial of October 8, 2024, the Python SDK method `client.beta.messages.batches.retrieve()` returns a `BetaMessageBatch` object with nine fields: `id`, `cancel_initiated_at`, `created_at`, `ended_at`, `expires_at`, `processing_status`, `request_counts`, `results_url` and `type`. Tunde can fill his panel from those fields instead of tracking them by hand.

```python
import anthropic

client = anthropic.Anthropic()
batch = client.beta.messages.batches.retrieve(batch_id)  # batch_id from creation
print(batch.id, batch.type, batch.processing_status)
print(batch.created_at, batch.ended_at, batch.expires_at, batch.cancel_initiated_at)
print(batch.request_counts, batch.results_url)
```